The SDK Tiering System assigns a published tier to official Model Context Protocol (MCP) SDKs, and the MCP SDK Working Group operates it. Operating it means reviewing requests for tier advancement, applying the relegation criteria, and maintaining the published tier assignments. Two levels of authority apply. Working group consensus is enough to advance or relegate an individual SDK. Changing the tiering criteria themselves takes more: working group consensus first, followed by approval from the Core Maintainers.